`claude_insights_report_template_created`, `claude_insights_report_template_updated` and `claude_insights_report_template_deleted` track Smart Reports templates in the Claude Compliance API feed (`GET /v1/compliance/activities`). A template is something reports can be started from, and a Smart Report is an aggregate analysis of organization usage. The three types correspond to an organization admin saving a new template, saving changes to one, and permanently deleting one. Reports already started from a deleted template are kept.